**Passing an AWS session token when updating a Managed Agents deployment**

An AWS session token does not go into curl's `--user` option in the Claude Platform on AWS example for Update Deployment, the beta endpoint that edits a Managed Agents deployment. That option holds only `$AWS_ACCESS_KEY_ID:$AWS_SECRET_ACCESS_KEY`, the pair used for SigV4 signing with `--aws-sigv4 "aws:amz:$AWS_REGION:aws-external-anthropic"`. The token travels separately, as its own request header next to the signature:

```bash
-H "x-amz-security-token: $AWS_SESSION_TOKEN"
```

The header name to remember for the session token is `x-amz-security-token`.